**Q: I'm retyping the C# MCP weather server from memory, and I wrote the coordinates path as an ordinary `$"..."` string. Is that what the sample does?**

Not quite. The `GetForecast` tool in the C# Model Context Protocol (MCP) tutorial weather server does use an interpolated string, but it hands that string to `string.Create` together with `CultureInfo.InvariantCulture`. The two `double` values, `latitude` and `longitude`, are thus formatted with the invariant culture when the request path is assembled:

```csharp
var pointUrl = string.Create(CultureInfo.InvariantCulture, $"/points/{latitude},{longitude}");
```

The file that defines the tools includes `using System.Globalization;` among its directives. The resulting `pointUrl` is the path of the tool's first request to the National Weather Service API at `https://api.weather.gov`.